Compliance Access Keys, one of the two key types for the Compliance API, are limited to organizations that belong to a Claude Enterprise tenant. What such a key can access is decided at creation, so the organizations it should cover need to be chosen beforehand. A newly made key covers a single organization. The exception is a key created at admin.claude.com.